**Q: A schedule shows as paused and nobody on the team admits to pausing it. Can self-hosted Claude Managed Agents do that by itself?**

It can. If something that the schedule uses has been archived or is missing, a vault for example, the server refuses the run and pauses the schedule. No person has to touch the deployment for that to happen.

To find the cause, use the server API key to list the runs that have errors, then work from each error to fix the scheduled deployment that stopped starting sessions. After the fix, keep in mind that only the deployment's creator can unpause it, so an administrator who didn't create it has to ask that person.